# Zoom Revenue Accelerator scopes: questions and answers on deals and teams

These answers draw on the granular-scopes reference in the Zoom plugin's OAuth skill, which lives in Anthropic's knowledge-work-plugins repository and lists the OAuth scope strings for each Zoom API endpoint.

**What does a read-only view of deals need?**
Three scopes cover it: `zra:read:list_deals` for List deals, `zra:read:deal` for Get deal information and `zra:read:list_deal_activities` for Get deal activities. Each also comes with an `:admin` suffix.

**How is an activity removed from a deal?**
Delete activity from the deal takes `zra:delete:deal_activity` or `zra:delete:deal_activity:admin`.

**Do the deprecated deals endpoints need different scopes?**
They do not. The four deprecated entries repeat the scopes of their current counterparts.

**Does one scope read everything about teams?**
No, the reference lists five. The account's teams come from List Account Teams under `zra:read:team_list:admin`, and one team's detail from Get Team Detail under `zra:read:team:admin`. Members and managers are listed under `zra:read:team_members:admin` and `zra:read:team_managers:admin`. List Unassigned Team Users takes `zra:read:unassigned_team_users:admin`.

**Which scope renames or moves a team?**
Both Update Team name and Move team to new parent fall under `zra:update:team:admin`.

**Where do additional-access grants and removals fall?**
Granting additional access to the current team or to target teams shares `zra:write:team:admin` with Create Team. Removing that access from the current team or target teams shares `zra:delete:team:admin` with Delete Team.